**How to pay for Claude usage in Niteshift through Anthropic**

Niteshift is a cloud agent platform that, according to the company, runs on Claude and the Claude Code harness while Niteshift itself concentrates on supplying a reliable cloud dev environment that clears bottlenecks for agents. It supports linked billing, a beta feature under which Anthropic bills you for the Claude usage that takes place in Niteshift.

1. **Check who bills your organization.** Linked billing is available on one condition: Anthropic must bill your Claude Platform organization directly.

2. **Link the organization.** If the condition holds, link your Claude Platform organization in Niteshift. From then on, the bill for Claude usage in Niteshift comes from Anthropic.

3. **Choose how to pay.** There are two options. You can use an existing Anthropic commitment, or you can pay as you go.

4. **Allow for the limit on credits.** Some credits can't be used with linked billing, so don't assume that every credit you hold will cover Claude usage in Niteshift.

5. **Keep any Niteshift subscription separate in your accounts.** Linked billing covers the Claude usage. Any subscription that Niteshift charges is billed separately.

As an illustration, take a team with an existing Anthropic commitment whose Claude Platform organization is billed directly by Anthropic. The team links that organization in Niteshift and applies its commitment to the Claude usage there. If Niteshift also charges the team a subscription, that charge is billed apart from the Claude usage.